A plant with no system connectors can still process a request for quote by pasting the customer's email and uploading the PDF. Lacking Microsoft 365 changes only how the RFQ arrives: it is pasted or uploaded instead of read from mail, while extraction into the intake form stays the same. That connector-free operation is how the `customer-inquiry-intake` skill in Anthropic's Claude for Manufacturing plugin is specified to run.